An automation for a language-school enrollment chatbot picks storage for new workspaces. A teammate mentions that one Amazon S3 destination is on its way out, yet a search of the Admin API output for a "deleting" state finds nothing.

In Enterprise Frontier Safeguards (EFS), a beta feature, the Claude Console shows **Deleting** while Anthropic finishes a delete of a customer-owned storage destination. A destination in that state can't be used.

The Admin API expresses this without a dedicated type. For an Amazon S3 bucket, `status.type` is `draining`, and the `status` object includes `removal_started`, which becomes `true` once a delete has begun. The automation should read both: `draining` together with a `removal_started` of `true` equals the Console's **Deleting**, and such a destination has to be left out of the candidates.